**"Under way" and the two-CA limit**

"Under way" describes a certificate authority (CA) replacement that blocks revocation on a Claude Enterprise MCP tunnel. A replacement that stopped at the limit of two CAs doesn't count, so an unused CA can still be revoked. When every non-revoked CA is in use, make room by removing a cluster or host whose CA no other install shares. If none fits, or the tunnel has one install, contact your Anthropic account team. Research preview tunnels need release 3.0.0 or later.